The docs.rs reference for the `anthropic` crate, at https://docs.rs/anthropic, is where the remaining Cargo features of the Anthropic Rust SDK (beta) are listed. Cargo features are optional parts of a crate. Anthropic's Rust SDK page tabulates `admin`, `schemars`, `bedrock`, `aws`, `vertex`, `google-cloud`, `foundry`, `opentelemetry-0_33`, `test-util` and `native-tls`, and that table is only partial. Features found on docs.rs are turned on like the rest, with `cargo add anthropic --features <feature>`.